**Q: What does the user actually receive at the end of the tax-season-organizer skill's quarterly estimate example?**

The user gets a written estimated tax summary. In this example from Anthropic's Small Business plugin, its heading shows the preparation date and two labels:

```
## Estimated tax summary — Q2 2025
Prepared April 24, 2025 · For review by your accountant · Not tax advice
```

Below that, the summary lists year-to-date net profit, annualized net profit and the assumed business type, which is sole proprietor in the example. It continues with self-employment tax, a federal income tax estimate, the total estimated annual liability and the quarterly payment. It closes with a safe harbor note on avoiding an underpayment penalty and a list of assumptions to review with an accountant.